**Q: New to hooks here. Could someone show me what auto-approving Read, Glob and Grep looks like in the Claude Agent SDK?**

In Python, the callback first ignores events other than `PreToolUse` (the event before a tool call), then checks the tool name:

```python
async def auto_approve_read_only(input_data, tool_use_id, context):
    if input_data["hook_event_name"] != "PreToolUse":
        return {}

    read_only_tools = ["Read", "Glob", "Grep"]
    if input_data["tool_name"] in read_only_tools:
        return {
            "hookSpecificOutput": {
                "hookEventName": input_data["hook_event_name"],
                "permissionDecision": "allow",
                "permissionDecisionReason": "Read-only tool auto-approved",
            }
        }
    return {}
```

Returning `"allow"` skips most permission prompts for those tools, and `{}` leaves the others to normal permission checks. The TypeScript version follows the same steps: it casts with `const preInput = input as PreToolUseHookInput`, defines `const readOnlyTools = ["Read", "Glob", "Grep"]`, and tests `readOnlyTools.includes(preInput.tool_name)`.